**The owner's own workflow as the place for eval inputs**

The owner's own workflow takes priority when proposed eval inputs for a Claude-powered app are presented for approval. It might be a viewer for prompts and transcripts, a notebook the owner likes, or an established markdown convention. Whichever exists is preferred to introducing a new format, including the default markdown review file. The reason is practical: the review only has value if the cases are read, and matching how the owner already works is what gets them read.